`client.leave()` and `ZoomVideo.destroyClient()` are the two cleanup calls that the Zoom plugin's framework-integrations guide prescribes for web apps built on the Zoom Video SDK. They run when the component unmounts, and in this order: the app first awaits `leave()` on the client it made with `ZoomVideo.createClient()`, and afterwards destroys the client.

```typescript
// Cleanup on unmount
await client.leave();
ZoomVideo.destroyClient();
```